A backend developer at a game studio has no admin rights anywhere. The Slack app for the team's AI assistant was installed in the workspace yesterday, and she wants it watching three alert channels without filing another ticket.

She can do that herself. Once the app for Claude Tag (@Claude in Slack channels) is installed in the workspace, any team member can bring it into the on-call channel and into each alert channel that should be watched:

```
/invite @Claude
```

She runs the command in every one of those channels. Anthropic's On-Call Kit notes in TAG-SETUP.md that managing routines needs no admin either. In the channel she can create, list, edit and disable them, and asking "what routines are set up here?" shows which ones exist.